**Where should a no-login test MCP server listen if the host also serves a tunneled one?** We're experimenting on a box that's wired to Claude Enterprise through an MCP tunnel, and the test server has no sign-in yet.

Give it a port that no tunnel route points to. A route, which tells the tunnel's proxy where to forward requests, exposes each path on its internal host and port. A server without sign-in that shares the routed port would be exposed along with the real one. Health checks and metrics follow the same rule when they run without authentication: keep them on an unrouted port. Only OAuth metadata, token, and registration endpoints can remain open on a route's port.